Getting a long-running agent into production calls for a harness, security controls and infrastructure. Anthropic packages these in a suite of composable APIs named Claude Managed Agents, intended for teams that build and deploy agents at scale. According to Anthropic, the way these agents make tool calls, handle context and retry is matched to the model's behavior, because the harness has been tuned to Claude.